`custom-connector`, the Claude for Manufacturing skill that links unsupported systems to the plugin, begins by checking whether the system's vendor already ships an MCP server. The plugin's README says that most of the time one does, nothing needs building, and an admin only has to turn it on. Whatever the skill reaches is mapped onto the same dataset every other skill already reads, so nothing downstream changes. Credentials are kept out of the conversation, and before handing the connection over the skill explains how it will eventually break.